The pull request for a code-review bot changed a single line, the Claude model name. The reviewer approved it on the grounds that no other setting had moved. The requests had never included an `effort` value, before or after.

An unset `effort` is not a constant on the Claude API. The default level differs by model, so the same request can run a level higher or a level lower after a model change. Since `effort` trades cost for intelligence, a before-and-after comparison of the bot may be measuring two changes at once.

The developer should look up what the old and new models each do when `effort` and `thinking` are omitted, and which levels the new model supports. Current documentation or the live Models API has the answer, which changes across releases. The cost profile then records the level that actually runs.